Opus 4.8 capped at Medium and Sonnet 5 with its effort menu open on High: these were the two models pictured in an example model access table for one role. The picture illustrated how a Claude Enterprise admin controls the models and effort levels a role can use. It accompanied the July 1, 2026 Claude changelog announcement of the beta feature named model entitlements.